SmartBear MCP is a plugin listed in the Claude marketplace on claude.com. According to its listing, it is an MCP server, and its job is to give AI access to SmartBear tools. The listing names seven of the tools that the server covers: BugSnag, PactFlow, QMetry, Reflect, Swagger, Zephyr and QTM4J. Because those names are introduced with the word "including", the list is not presented as exhaustive. The plugin's marketplace page carries an "Add to Claude" link.